**Q: When developers run /login against our Claude apps gateway, Claude Code shows a short hex string. What should they compare it with?**

That string is the first 16 characters of the SHA-256 fingerprint of the gateway's TLS certificate, displayed as lowercase hexadecimal with no colons. As the administrator, publish the expected fingerprint alongside the Claude apps gateway URL so developers have a value to check it against.

To print the full fingerprint in the same format from your certificate file, run:

```bash
openssl x509 -noout -fingerprint -sha256 -in cert.pem | cut -d= -f2 | tr -d : | tr 'A-F' 'a-f'
```

The pipeline removes the colons and lowercases the letters. Its first 16 characters should match what the `/login` prompt displays. Claude Code pins the certificate per hostname on first connect.